**Got a code execution call in the response but no result block. Same response also calls one of my own tools. Bug?**

That is expected behavior on the Claude API. When Claude calls one of your client tools (tools your application runs itself) alongside the code execution tool, the API returns the code execution call without its result.

To get the result, run your client tools and send back their `tool_result` blocks in the next request. The code execution result then arrives in a later response. Write your response parser so that it tolerates a code execution call with no result beside it, and have it look for that result after the client tool results have been submitted.